A warehouse logistics team halted its hourly stock-reconciliation agent for three days during a database migration. The migration is finished, and the engineer hesitates to switch the job back on, fearing that 72 skipped runs will all start at once against the new database.

The job is a paused scheduled deployment in Claude Managed Agents (beta), where each cron firing creates a session. Resuming it does not replay anything:

```
POST /v1/deployments/{deployment_id}/unpause
anthropic-beta: managed-agents-2026-04-01
```

UnpauseDeployment resumes from the next scheduled occurrence, with no backfill of the firings missed during the pause. The Python and TypeScript SDKs expose it as `client.beta.deployments.unpause`. If the team wants one reconciliation right away instead of waiting for the next hour, `POST /v1/deployments/{deployment_id}/run` triggers a manual run immediately.